**`reason` values in `input_transformations`, sorted by responsibility**

The `reason` field of an `input_transformations` entry (Claude API, beta header `thinking-binding-controls-2026-08-01`) explains why a thinking block was dropped or flagged. Three values are documented:

* `prefix_binding_mismatch`: the content before the block changed, and the developer has to fix it.
* `model_binding_mismatch`: not the developer's to fix.
* `organization_binding_mismatch`: not the developer's to fix.

Any entry with an unrecognized `type` or `reason` should be ignored by your code.